`AWS_REGION` by itself does not switch the Anthropic CLI (`ant`) to Claude Platform on AWS. Any one of three other inputs does: the AWS workspace ID (`ANTHROPIC_AWS_WORKSPACE_ID` or `--aws-workspace-id`), the `--aws-region` flag, or an AWS API key (`ANTHROPIC_AWS_API_KEY` or `--aws-api-key-stdin`). The region flag and the region variable therefore differ in effect. AWS support starts at `ant` 1.42.0, and higher-ranking credentials such as `ANTHROPIC_API_KEY` still win if present.